**PDF Processing Advanced Reference**

"PDF Processing Advanced Reference" is the title of the file `research-agent/.claude/skills/pdf/REFERENCE.md` in Anthropic's GitHub repository anthropics/claude-agent-sdk-demos. It belongs to the pdf skill of the repository's multi-agent research system, which coordinates specialized subagents to research a topic and generate PDF reports. The file contains advanced PDF processing features, detailed examples, and additional libraries not covered in the main skill instructions. Its examples include the Python library pypdfium2 and the JavaScript library pdf-lib, and it closes its tips with advice on performance and memory.